**Effort levels and interaction count for coding tools on Claude Sonnet 5**

The effort parameter on Claude Sonnet 5 trades capability against speed and token spend, and for coding products the levels to choose are `xhigh` and `high`. Effort is one of three levers for getting both performance and token efficiency. The other two are adding autonomous features, such as an auto mode, and cutting how often users have to step in. These levers matter because an autonomous, asynchronous agent with one user turn can behave differently, and use tokens differently, from an interactive, synchronous agent with many user turns.